To learn why Claude has a given credential in a Slack channel, an admin needs to see whether it was added on the channel's own page or came down from the workspace or **Slack**. Claude Tag reports that origin per bundle, and per item outside any bundle, in the **Inheritance** column; items supplied by a bundle sit beneath its row. Going to `claude.ai/admin-settings/claude-tag`, choosing the **Channels** tab under **Claude's access**, and opening the channel leads to this view, the channel's **Claude's access** table.